An IT administrator at a shipping company is asked whether the legal team can adopt a plugin whose preset tools differ from the ones the company pays for. He suspects that each workflow is tied to one vendor.

The CONNECTORS.md file of the Legal Productivity Plugin, in Anthropic's knowledge-work-plugins repository, says otherwise. It calls plugins "tool-agnostic": they describe workflows in terms of categories, such as cloud storage, chat and office suite, rather than specific products. The plugin's `.mcp.json` file pre-configures specific MCP servers, which are how tools get connected, but any MCP server in that category works. For each category, then, the administrator checks whether the company's own tool has an MCP server. In chat, for example, Slack is the included server and Microsoft Teams is listed as another option.